The stakeholder-update skill belongs to Anthropic's Product Management plugin, which lives in the GitHub repository anthropics/knowledge-work-plugins. Its job is to generate a stakeholder update tailored to the audience and the cadence. The skill's usage line is:

```
/stakeholder-update $ARGUMENTS
```

Its argument hint, `<update type and audience>`, shows what goes in place of `$ARGUMENTS`: the kind of update wanted and the people who will read it.